**What replaced HTTP+SSE in MCP**

Anyone who meets an MCP (Model Context Protocol) implementation built on the HTTP+SSE transport is looking at the design from protocol version 2024-11-05, where SSE stands for Server-Sent Events. That transport received a successor in protocol version 2025-03-26. The replacement is named Streamable HTTP. The two dates pair up this way: 2024-11-05 goes with HTTP+SSE, and 2025-03-26 marks the introduction of Streamable HTTP.